Polling an environment for self-hosted work in Rust may come back without a work item. The Anthropic Rust SDK expresses this in the return type, `Option<BetaSelfHostedWork>`, which means a caller needs a branch for `None` as well as for `Some`. The request behind it is `GET /v1/environments/{environment_id}/work/poll`, made by the beta method `client.beta().environments().work().poll` with a `WorkPollParams` argument.

```rust
// poll_params is a WorkPollParams; the result can be None
client.beta().environments().work().poll(poll_params).await
```